Mac users who manage software with Homebrew can get the newest Claude Platform command-line tool by running `brew install anthropics/tap/ant`. An install script covers more systems, namely Linux, WSL (Windows Subsystem for Linux) and macOS as well:

```bash
curl -fsSL https://platform.claude.com/install/ant.sh | sh
```

Either method gives you the latest `ant` CLI, which is the version required when signing in with the `org:admin` scope to administer a Claude Console organization.